**Agentic testing at Capitec**

Capitec, one of South Africa's largest banks by client volume, is investing heavily in agentic testing, meaning software testing carried out by AI agents. According to Anthropic's customer story on the bank, Claude has already found faults in this work that no human tester would have tried. The story reports this investment alongside the move of Capitec's rebuilt internet banking into production in November 2026.